**Created the staff organization, then accepted the EFS terms**

*Our customer-traffic org has Legacy ZDR org-wide. A colleague's plan is to create the internal org on Monday and accept the Enterprise Frontier Safeguards terms on Tuesday. Harmless?*

Reverse it. Organization-wide Legacy zero data retention (Legacy ZDR) is copied to a new internal organization, the one for staff use of Claude, only when the terms for Enterprise Frontier Safeguards (EFS, in beta) are accepted before that organization is created. With your colleague's order, no copy happens.

Even in the right order, wait before sending traffic. Any request sent from the new organization before Legacy ZDR is on there is retained. Your other organizations aren't affected.